Searching a codebase for `"disabled"` can turn up nothing even though the Claude API complained that `xhigh` or `max` effort is unsupported "when thinking is disabled". With Claude Sonnet 5.5 this is expected, because the phrase in that 400 `invalid_request_error` also covers the off value that this model takes. The developer can bring `output_config.effort` down to `high`, or enable adaptive thinking by omitting `thinking` or sending `{"type": "adaptive"}`. The setting to search for is `"thinking": {"type": "between_tools"}`.